No choice of model gives a Claude Managed Agents developer a non-beta version of agent-written orchestration. Whichever model is selected, the ability of an agent to write a program that runs many agents and merges their results is in beta, and it depends on the beta header `managed-agents-2026-04-01`. The feature that provides this ability is dynamic workflows.